**Q: I'm about to write a helper that loops over Claude's response blocks in Rust and feeds the text to serde. Is there something built in before I do?**

Skip the helper. The Claude Rust SDK has `parse_output()` on the response for structured outputs, the feature where Claude's reply follows the JSON schema in your `output_config`. It parses the result for you, so locating a text block and decoding it by hand is unnecessary. Annotate the binding as `serde_json::Value` to get generic JSON, and let `?` propagate any error.

```rust
let response = client.messages().create(params).await?;

let contact: Value = response.parse_output()?;
println!("{contact:#}");
```

Here `params` is a request built with a raw schema, and `Value` is imported from `serde_json`. For a contact-extraction schema sent to Claude Opus 5.6, this printed:

```json
{
  "name": "John Smith",
  "email": "john@example.com",
  "plan_interest": "Enterprise",
  "demo_requested": true
}
```